**Enterprise-managed authorization in an MCP Inspector server's OAuth Settings**

**Enterprise-managed authorization** is a per-server option under OAuth Settings in the MCP Inspector web client. With it on, the connection is routed through the enterprise identity provider (IdP) configured in Client Settings, the install-level configuration shared by every server, in place of an interactive login. The option also adds two fields: **Resource AS Client Private Key**, and **Resource AS Expected Issuer**, the issuer to pin.